**Q: Say a connector wasn't available during an asset-comps run. Does that get reported under Gaps?**

Usually not. In the asset-comps skill (anthropics/life-sciences), Gaps is one flat list of what couldn't be found, verified or searched, plus the anomaly flags that affect the reader. Notes about the run itself go in `iteration_notes` in progress.json. These include which tools or connectors were available, whether the run was unattended, and what was or wasn't downloaded.

A run note appears in Gaps in two cases only. Where it limits a stated fact, a clause goes beside that fact. Where it limits how completely competitors were searched, the map says which registries, regions or kinds of source weren't covered and what the list may therefore miss.